Sofia runs a nonprofit with no subscription to salary surveys, and she wonders where Claude would get its figures if she asked what to pay a program director. The `/comp-analysis` skill in Anthropic's HR plugin gives Claude two paths, depending on which tools are connected.

When a `~~compensation data` connector is available, the skill tells Claude to pull verified benchmarks. That name is a placeholder for a connected compensation data tool. Without the connector, Claude is told to use web research, public salary data and context that the user provides, which is Sofia's case. One instruction applies on both paths: "Always note data freshness and source limitations." Sofia can therefore expect her figures to come with notes on how recent the data is and where its sources fall short.